**Four checks for HD readiness in a Zoom web session**

Learning what a browser can do with HD takes four checks in the Zoom Video SDK for Web. First comes SharedArrayBuffer, which HD requires. Next are the system requirements, whose `.video` property reports video compatibility, and then the feature requirements. The last step must wait until the client has joined, and it makes five calls on the media stream. The partner-built Zoom plugin in anthropics/knowledge-work-plugins calls this the complete HD detection flow and wraps it in a function named `checkHDCapability`.

```javascript
const sabAvailable = typeof SharedArrayBuffer === 'function';
const compatibility = ZoomVideo.checkSystemRequirements();
const features = ZoomVideo.checkFeatureRequirements();

// After joining
const stream = client.getMediaStream();
stream.isSupportHDVideo();
stream.getVideoMaxQuality();
stream.getMaxRenderableVideos();
stream.isSupportMultipleVideos();
stream.isSupportVirtualBackground();
```